**I cleaned the verification wording out of our prompts for Claude Opus 5. Our orchestration code still injects a follow-up "confirm the work is correct" pass, though. Since that's code and not prompt text, can it stay?**

It should go as well. Legacy harness scaffolding, meaning the code around the model that adds separate verification steps, has the same effect on Claude Opus 5 as an explicit verification instruction in the prompt. Claude Opus 5 verifies its own work unprompted, so an extra pass imposed by the harness leads to over-verification.

Dropping the step reduces wasted tokens with no loss in quality. Search your pipeline for stages whose only job is to ask Claude Opus 5 to verify again, and remove them along with the prompt lines.